**Am I reading plugin-dev's skill guidance correctly that repeated code becomes a script, boilerplate becomes an asset, and schemas become a reference?**

Yes, that matches the three example skills that plugin-dev's skill-development skill uses to illustrate planning a skill's resources.

- A `pdf-editor` skill handles "Help me rotate this PDF." Rotating a PDF means rewriting the same code each time, so `scripts/rotate_pdf.py` is worth storing.
- A `frontend-webapp-builder` skill handles "Build me a todo app." The same boilerplate HTML/React is needed each time, so an `assets/hello-world/` template holds those project files.
- A `big-query` skill handles "How many users have logged in today?" Querying BigQuery means rediscovering table schemas and relationships each time, so `references/schema.md` documents the schemas.